**What actually changes in IAM when I pass `user_profile_id` to the EFS Terraform?**

The external ID does. In the Enterprise Frontier Safeguards (EFS) setup for Amazon S3:

```
empty: anthropic-efs:<organization_id>
set:   anthropic-efs:<organization_id>:<user_profile_id>
```

With a value, the bucket's roles accept only the calls Anthropic makes for that one customer. With it empty, they accept calls for the entire organization, and that can include the company's other customers.

The variable is meant for a bucket serving one customer of a company that offers Claude to its own customers. For such a bucket, never apply without it: add `-var "user_profile_id=<ID>"` on every apply, unless your copy of the file has the value written in.